# Telemetry and error reports in the Claude Science desktop app

The Claude Science desktop app was a standalone app that has closed: access ended on December 16, 2026, or January 8, 2027 for Enterprise, and Claude Science is now in Claude. The app sends two kinds of diagnostic data, and one set of controls covers both.

The first kind is product-usage telemetry, which goes to Anthropic. It consists of event counts and timings and excludes conversation content. Members have no in-app setting for it, and consent is covered by the organization's acceptance of Anthropic's commercial terms.

The second kind is the error report. When the app runs into an error, it sends a report to the error-reporting service that Anthropic uses. The report identifies the error type and the place in Claude Science's own code where the error occurred. It also carries the app version, the runtime version, the operating system version, and the app's most recent telemetry events.

Redaction happens on the member's computer before a report is sent. The app removes error messages and blanks code locations that lie outside Claude Science's own code. A report holds no conversation content, research data, file contents, or file paths, and it holds no usernames, account identifiers, or organization identifiers.

An admin can turn off both kinds on managed devices in either of two ways. One is a line at the top of config.toml, above the first line in square brackets, which can be deployed through MDM (mobile device management):

```toml
disable_telemetry = true
```

The other is the `DO_NOT_TRACK` environment variable, set for example to 1 where the app reads it at launch. Both are device-level settings. Organization settings offers no telemetry toggle per member or per organization.